An event website whose branding is fetched from a company's own web domain, paired with a short RSVP form, is something a user can ask Claude to create. One published example requests a site for a Q1 leadership summit in Chicago on March 12, with branding pulled from acme.com and an RSVP form of two questions. That example shows the branded event page capability of the RSVPify connector in the Claude marketplace.